**Wall-clock estimate for a full Claude eval run**

The wall-clock estimate predicts how long a full Claude eval run will take. It starts from the pilot, an initial run on M of the N cases, which is timed end to end and then scaled:

```
(pilot wall-clock) × (N cases / M pilot cases)
```

Intuition is never an acceptable basis for this number. The result supplies the "~Z minutes" stated before the run begins.